**`excludedCommands` for TLS failures in the Claude Code sandbox**

`excludedCommands` is the Claude Code sandbox setting that lists commands to run outside the sandbox. On macOS it is the right place for Go-based tools such as `gh`, `gcloud`, or `terraform` that fail TLS verification when you don't use a MITM (man-in-the-middle) proxy. In that situation, list the failing tools there and leave `sandbox.enableWeakerNetworkIsolation` off. That other key opens the system TLS trust service to sandboxed commands, reduces security, and serves setups that have a MITM proxy and a custom CA.